To have Claude Fable 5.2 produce up to 2.5x more output tokens per second inside Microsoft Foundry, point Messages API traffic at a deployment of `claude-fable-5-2-fast` and send no `speed` value. Claude Mythos 5.2 works the same way, with its own model ID ending in `-fast`. These IDs identify the fast mode versions of the two models, and the hosting option that lists fast mode as available for them is Microsoft Foundry (hosted on Anthropic).